TennCare, Tennessee's Medicaid program, is fully managed-care, according to the state Medicaid policy checklist in the fraud-detection skill of Anthropic's anthropics/healthcare repository. It publishes about 47 short policy PDFs that the command-line tool curl can fetch. Two other sets of documents are harder to reach: the Rules chapter 1200-13, hosted on tnsosfiles (S3), returns 403 (forbidden) errors, and 4 legacy TCMIS manuals sit behind an ASP dropdown.